Sofia runs site reliability for an online shop and is packaging her team's incident skills for Claude Code. She wants to call the package "Incident Tools" and to show teammates a one-line summary of it.

Both wishes map to fields in `plugin.json`, the manifest of a Claude Code plugin. The `name` field is required and must not contain spaces, so "Incident Tools" won't do, while `incident-tools` will. The name identifies the plugin and also becomes the prefix on each skill and agent it provides. The `description` field holds the text users see for the plugin in `/plugin`.

```json
{
  "name": "incident-tools",
  "description": "Skills for on-call incident work"
}
```

With this manifest, a skill named `triage` is run as `/incident-tools:triage`, so Sofia is also choosing what her teammates will type.